A robotics firm plans to swap one repository for another in Claude's Slack configuration. The combined update is refused, so a developer considers two steps: remove the old repository now and add the new one afterward.

That plan is risky. In the Claude Tag API (beta, Claude Enterprise organizations only), some Claude organizations can't add repositories, plugins, credentials, or domain entries to a Bundle, the configuration that holds them. For a restricted organization, a request that both adds and removes is refused whole, so the failed swap left the old repository in place.

A remove-only request is allowed under some restrictions, such as not being enabled to run Claude's sessions in the cloud. Step one could then succeed while step two fails, and the firm might be unable to add the old repository back. The developer should first ask the Anthropic account team what the organization can change.